**One of our Claude agent tasks makes about a dozen API calls. What's the right way to arrive at a dollar figure for the whole task?**

Price each call separately, then add the calls together. Every Claude API response carries a `usage` object with five token counts, and each count bills at its own rate:

1. uncached input
2. 5-minute cache writes
3. 1-hour cache writes
4. cache reads
5. output

Multiply each count by its rate to get the cost of one request. The task's cost is the sum of those amounts over every request the task made. If you want the aggregate rather than your own tally, the Usage and Cost Analytics API reports it. When the advisor tool (beta) or compaction is enabled, sum over `usage.iterations` instead of the top-level totals.